**Should I wait for `requires_action` before answering custom tool calls?**

*My handler queues custom tool calls and answers them once the Managed Agents session goes idle with `requires_action`. Does that hold up with workflow runs?*

It can leave a thread waiting. In Claude Managed Agents (beta), each agent in a workflow run (a background execution of a program the agent wrote) works in its own session thread. One of those threads can be waiting on your client while the session's status remains `running`. The `requires_action` idle comes when no thread is working, so it can be absent while other threads are busy.

Respond to each `agent.custom_tool_use` event when it arrives on the stream. You can answer a run thread's tool calls from the primary stream.